The `<use_parallel_tool_calls>` block is a stronger system prompt for the Claude API, recommended when default prompting does not produce enough parallel tool calls (several tool calls in one response). Weak prompting is a common cause of that shortfall.

```text
<use_parallel_tool_calls>
For maximum efficiency, whenever you perform multiple independent operations, invoke all relevant tools simultaneously rather than sequentially. Prioritize calling tools in parallel whenever possible. For example, when reading 3 files, run 3 tool calls in parallel to read all 3 files into context at the same time. When running multiple read-only commands like `ls` or `list_dir`, always run all of the commands in parallel. Err on the side of maximizing parallel tool calls rather than running too many tools sequentially.
</use_parallel_tool_calls>
```